A blocked setup ticket has sat for days at a landscaping franchise. The developer building a usage report asked a team lead to generate credentials in claude.ai, and the team lead could not get it done. The franchise is a Claude Enterprise organization, and the report needs the Claude Enterprise Analytics API, which returns organization-wide engagement, adoption, and cost data.

The ticket went to the wrong person. Turning on the Analytics API and creating Analytics API keys are both reserved for the organization's primary owner, so the developer should route the request there. A different role handles the other analytics product. The Claude Code Analytics API, which reports daily Claude Code metrics for organizations on the Claude Platform, needs a Console Admin API key, and an organization admin creates that key in the Claude Console.